**Q: We want Claude Tag to call Google Cloud APIs. Do I have to upload a service account key?**

No key upload is involved. A Claude Tag Google Cloud identity connection uses workload identity federation. You create a workload identity pool in Google Cloud, Claude exchanges a short-lived identity token at that pool, and it calls Google Cloud APIs with the result. No service account key is stored in Claude.

The identity token names your organization and the agent making the request, where an agent is Claude's identity in one Slack channel. Your pool's attribute condition decides which tokens Google accepts, so that condition is where you control which organization and which agents get through.